`cma-server-image`, `cma-dispatcher` and `cma-sandbox` are the three images that you build and push yourself for self-hosted Claude Managed Agents on Kubernetes. `PLATFORM` is your nodes' architecture. `TAG` is the release version, found after the `v` in the archive's name, and both Helm charts expect it as the image tag. Run the builds from the extracted archive's top directory:

```bash
REGISTRY=us-docker.pkg.dev/my-project/cma
TAG=1.2.3
PLATFORM=linux/amd64

docker buildx build --platform "$PLATFORM" -f kubernetes/server/Dockerfile -t "$REGISTRY/cma-server-image:$TAG" --push .
docker buildx build --platform "$PLATFORM" -f kubernetes/dispatcher/Dockerfile -t "$REGISTRY/cma-dispatcher:$TAG" --push .
docker buildx build --platform "$PLATFORM" -t "$REGISTRY/cma-sandbox:$TAG" --push kubernetes/sandbox
```